An R&D director at a company that manufactures chips has engineers who use AI only to finish the line of code they are typing. She wonders whether other teams get more from it, especially on schedules and on manufacturing research.

Anthropic takes up this question in its on-demand webinar "Claude Code for Semiconductor Teams." According to Anthropic, leading hardware and software engineering teams are moving beyond autocomplete to build AI-native semiconductor workflows. Anthropic says these workflows compress SDLC (software development life cycle) timelines and accelerate manufacturing R&D. That is Anthropic's own characterization, and the webinar invites viewers to learn how such teams are doing it. The session is an open ask-me-anything with Anthropic's Applied AI team, and the director can watch it at https://claude.com/resources/webinars/claude-code-for-semiconductor-teams.